Two teams at a banking-app vendor share a test-writing agent. One team experiments with its prompt every week, while the other runs a release agent that should keep delegating to version 4, the one they have vetted. Copying the helper into a frozen duplicate was the proposed workaround.

Claude Managed Agents (beta) lets the delegating agent, the coordinator, fix a roster member at a chosen version. The entry in `multiagent.subagents.predefined_agents` is written as an agent reference, shown here in Python:

```python
"predefined_agents": [
    {"type": "agent", "id": test_writer.id, "version": 4},
]
```

The `version` key is optional. An agent reference without it pins whichever version is latest at the moment the coordinator is saved with `agents.create()` or `agents.update()`. A third option, the bare ID string such as `test_writer.id`, references the latest version of the stored agent. Since the release team knows the number it wants, the explicit `"version": 4` fits.